An elevator maintenance firm's developer wants Claude Enterprise cloud sessions that were created this quarter and touched this week. Combining both date ranges in one request returns a 400.

The Compliance API remote session list (`GET /v1/compliance/apps/sessions/remote`) has two rules here. With `order_by=updated_at`, which sorts by latest transcript activity, the only additional filter permitted is `organization_ids[]`. That rules out `created_at` ranges, `user_ids[]` and `project_ids[]`. In the other direction, `updated_at.*` filters are valid only with `order_by=updated_at`. Breaking either rule produces the 400.

```bash
--data-urlencode "order_by=updated_at" \
--data-urlencode "updated_at.gte=2026-12-03T08:00:00Z" \
--data-urlencode "organization_ids[]=91012d09-e48b-438e-a489-1bebfd8fa6f9"
```

Each entry still includes `created_at`, `user` and `claude_project_id`, so the developer can narrow the results in application code. Requests in this ordering also have a rate limit of their own, which matters for frequent polling.